`webinar_token:read:admin:local_archiving` is a Zoom classic OAuth scope described as "View local archiving webinar token information". Its associated API is Get a webinar's archive token for local archiving. The classic scopes reference of the partner-built Zoom plugin, in Anthropic's knowledge-work-plugins repository, lists this scope only in the admin form, whereas the live streaming and local recording webinar token scopes each appear with and without `admin`.